**Cost tracking in the Claude Agent SDK: three adjustments**

Cost tracking in the Claude Agent SDK is accurate only when the application handles three details. First, the `output_tokens` count on an assistant message is a placeholder, and the real count arrives on the result message. Second, a conversation that fails partway has still consumed tokens, so error results count too. Third, cache tokens are priced differently from standard input tokens: creating cache entries is charged at a higher rate and reading them at a reduced rate. These points apply to both the TypeScript and Python SDKs.